`MessageParam::user()` builds a user turn for the Claude API and accepts two shapes of input in the Anthropic Rust SDK (beta). One is a plain string. The other is an array of blocks, in which `ImageBlockParam` and `DocumentBlockParam` values are converted with `.into()` and listed beside `ContentBlockParam::text(...)`:

```rust
let greeting = MessageParam::user("Hello, Claude");

let question = MessageParam::user([
    ImageBlockParam::from_url("https://example.com/photo.jpg").into(),
    ContentBlockParam::text("What does this photo show?"),
]);
```